A platform team lead blocks nonessential traffic from Claude Code across his company, which also switched off the "How is Claude doing this session?" survey. He misses those ratings and has started polling developers with a monthly spreadsheet.

If the organization captures survey responses through its own OpenTelemetry collector, it can opt the session quality survey back in with one environment variable:

```
CLAUDE_CODE_ENABLE_FEEDBACK_SURVEY_FOR_OTEL=1
```

Claude Code then shows the survey again and logs ratings to the configured collector only. The traffic block otherwise holds: the follow-up asking to share a session transcript stays disabled, and so does all other Anthropic-bound feedback traffic. The lead gets per-session satisfaction ratings in his own collector while `CLAUDE_CODE_DISABLE_NONESSENTIAL_TRAFFIC` remains set.